A developer with no need to run an execution environment, working on a supported platform and model (for example, Claude Sonnet 5.6 on the Claude API), can let Claude call tools from code without hosting any infrastructure. A tool definition turns it on. Containers, code execution, and secure tool call communication are Anthropic's job, and the sandbox is safe by default, with an opinionated Python environment and instructions optimized for Claude. This option is Anthropic-managed execution of programmatic tool calling.